`"display_name": null` in the body of a request to the Claude API's beta Update External Storage endpoint clears the display name of the External Storage, a bucket in the organization's own cloud account. An empty string is not a substitute: `display_name` has a minimum length of 1, so `""` is not a valid value.

```json
{
  "display_name": null
}
```